# Reference table: the 24 tools of the Docusign plugin for Claude

The Claude marketplace listing for the Docusign plugin names 24 tools. Sorted by the subjects in their names, they fall into five groups.

| Group | Number of tools |
|---|---|
| Users and accounts | 4 |
| Envelopes and templates | 9 |
| Recipients and reminders | 3 |
| Agreements | 4 |
| Workflows | 4 |
| **Total** | **24** |

The first three groups account for 16 of the 24 tools and are spelled out below.

**Users and accounts.** Three tools refer to users: `getUserInfo`, `getUser` and `getUsers`. The fourth, `getAccount`, refers to the account.

**Envelopes and templates.** This is the largest group in the Docusign plugin:

- `getEnvelopes`
- `getEnvelope`
- `getTemplates`
- `resolveEnvelopeSendMethod`
- `createEnvelope`
- `createEnvelopeWithDocuments`
- `updateEnvelope`
- `listEnvelopeDocuments`
- `updateEnvelopeTabs`

Eight of these nine names contain the word "Envelope". The exception is `getTemplates`, the only tool in the plugin with templates in its name.

**Recipients and reminders.** The smallest group holds `listRecipients`, `updateEnvelopeRecipients` and `sendReminder`. One of them, `updateEnvelopeRecipients`, mentions both envelopes and recipients, and it is counted here under recipients. The tool `sendReminder` is the only one named for reminders.

The remaining eight tools divide evenly between agreements and workflows, with four in each group.